Carta Cap Table is a plugin in the Claude plugin marketplace, with its listing at claude.com/marketplace/plugins/carta-cap-table. The listing describes it as a set of skills and hooks for querying cap tables, grants, SAFEs, 409A valuations and financing rounds. A second description on the same page names waterfall scenarios in place of financing rounds. Both descriptions end with "and more", so the named subjects are not presented as a complete list.